**`api.anthropic.com` in Claude Code**

`api.anthropic.com` is the host Claude Code uses for Claude API requests. The same host handles the domain safety check for the WebFetch tool, feature flag fetches, and telemetry event logging. For a proxy that allows or inspects model requests by URL path, the rule should match the `/v1/messages` prefix and not only the exact path, because Claude Code can also send model requests to paths under `/v1/messages/`.